The close-month skill in Anthropic's Small Business plugin (repository anthropics/knowledge-work-plugins) closes the books, refreshes the cash forecast and publishes a close packet. Its instructions tell Claude to finish each run with a recap of one paragraph. That paragraph covers revenue and margin, the gaps still open, the midpoint of the 30-day forecast along with its top risk, and the file paths.